**Q: Can someone explain Enterprise Frontier Safeguards plainly? Who qualifies, where do the copies go, and who looks at flags?**

Enterprise Frontier Safeguards is a Messages API feature that provides Zero Data Retention (ZDR) to eligible organizations using Claude's most capable models. Eligibility is a condition, so it is not open to every organization.

The copies are called Sealed Safety Data. They are encrypted copies of your prompts and responses, and they are written to storage that your organization owns.

Automated safety monitoring still finds flagged cases. Anthropic Human Review is always off under this feature, which means your own team reviews those cases.